Lena, a DevOps contractor, pastes a key identifier from an old ticket into a request that sets encryption for a client's Google Cloud project and gets HTTP 400. A second identifier fails with 400 as well, under a different code.

She is using the Claude API beta endpoint Update Google-Managed Project Data Controls, `POST /v1/organizations/providers/google/projects/{project_number}/data_controls`, where `external_key_ids` assigns an External Key ID (`ekey_...`) to each region. The value of `error.details.error_code` separates the two failures:

- `external_key_not_found` means the organization has no active External Key with the given ID.
- `external_key_provider_mismatch` means the External Key is held by a key management service that the endpoint does not take.

Both messages name the field, which shows Lena the entry to correct. The `external_key_provider_mismatch` message also names the service the endpoint takes. She needs the ID of an active External Key in the client's organization, held by that service.